**The same long MCP tool, two different outcomes**

A 12-minute MCP tool that reports its progress about once a minute can finish in one client and time out in another. Where the limit applies to the gap between progress updates, each update grants more time and the tool completes. That is how Claude Code works. Where the limit applies to the total length of the call, updates don't solve the problem. The Claude app works that way, allowing four minutes per call to a remote MCP server on the web and desktop.